`tracking-config` is an optional input of the `bump-plugin-shas` action (anthropics/claude-plugins-community). It holds a path, resolved from `$GITHUB_WORKSPACE`, to a JSON file committed in the caller repo, such as `.github/bump-tracking.json`:

```json
{"releases-only": ["some-plugin", "another-plugin"]}
```

The default is empty, in which case every entry tracks HEAD. A path that is set but points to a missing or malformed file fails the whole run, so the README advises wiring the file and the input in the same PR.